Choir directors who use a rehearsal-planning app keep retyping the same background: the tenors are short this season, and the spring concert needs a piece under four minutes. The developer has been pasting old conversation excerpts into every new prompt by hand.

In Claude Managed Agents, information that must outlast a session goes in a memory store. This is a collection of text documents that the agent both reads and writes, so what it records about the tenor section in one session persists for later ones.

After a full season those documents may have grown untidy. Dreams is the job meant for that moment. It takes two inputs, a memory store and the transcripts of past sessions, and it writes a new memory store with the contents reorganized.